A reviewer at a homework-help service on Claude Platform on AWS has a role allowing `aws-external-anthropic:Get*` and `List*`, yet cannot open the list of cases raised by automated safety monitoring. The administrator is puzzled, because the route is a plain `GET /v1/compliance/review/cases`.

IAM wildcards match action names, and the Safety Cases API actions begin with `Reveal` or `Respond`. `Get*` and `List*` therefore match none of them. The miss applies in both directions: an `Allow` on those patterns grants nothing here, and a `Deny` on them blocks nothing.

Among managed policies, only `AnthropicFullAccess` includes these actions. For narrower access, name the needed ones from this list with `Resource: "*"`:

```text
aws-external-anthropic:RevealAccountComplianceReviewCases
aws-external-anthropic:RevealAccountComplianceReviewNotices
aws-external-anthropic:RevealAccountComplianceReviewItem
aws-external-anthropic:RespondToAccountComplianceReviewCase
```